Before a big deal closes, a chief financial officer notices two lines in the customer's data terms. One puts no ceiling on what his company could owe. The other requires all data to stay in a single country. He wants to know how serious each is.

The dpa-review skill in the privacy-legal plugin of Anthropic's claude-for-legal repository addresses both in its processor-side review, used when a customer sends its Data Processing Agreement. It calls uncapped processor liability a "bet-the-company" risk and tells Claude to apply the team's playbook position on liability for data. Hard data residency, meaning a single country or data center, is flagged because it may not match the processor's architecture. There the skill has Claude apply the playbook position on data location and confirm what the company can actually commit to.